Grace administers an organization that is on zero data retention. A colleague pointed one Workspace at the team's own storage for a trial that has now ended. She wants to undo it by script and first reaches for the value `internal`.

In the Claude API's Update Workspace endpoint (`POST /v1/organizations/workspaces/{workspace_id}`, beta organization API), the field is `inference_data_privacy.safeguards_storage`, which governs data that Anthropic's safeguards systems retain. It requires the `anthropic-beta` value `efs-2026-10-01`. For zero data retention organizations, changing it to `external` turns retention on, as the trial did. Setting `none` turns retention off and detaches this field's External Storage. Changing to `internal` must be done in the Console.

Grace wants `none`. Since her change detaches storage, an Admin API key can't make it; she uses an OAuth token or an API key belonging to a user or service account.